**If the claim-chart gap list names an element, I shouldn't read that as a verdict on the merits, correct?**

Correct. The claim-chart skill in Anthropic's claude-for-legal repository says directly that gap detection is not a conclusion about the merits. It describes the result as "a map of where the case is light." The list is still central: the skill calls gap detection "the killer output" and the point of a civil element chart. Once the evidence has been mapped against each element of the cause of action or defense, Claude produces a list of the elements that have thin or no evidence behind them.